A single Enterprise Frontier Safeguards (EFS) user profile that covers a whole application on Claude Platform says nothing about which of your customers is behind a request. Its ID is the same on every request. Keep that link in your own logs: with each message ID, record the ID that you use for the customer.